**Q: Someone told me I need to hand over an email address to do the Research Desk workshop. Is that really a prerequisite?**

Yes. Anthropic's Research Desk workshop (in the GitHub repository anthropics/cwc-workshops) builds agents that read SEC filings, and the SEC's EDGAR system requires a contact identity on automated requests. Any real address works.

The email is one of three requirements. You also need an Anthropic API key with Managed Agents access, which you get from the Claude Console (https://platform.claude.com) under Settings → API keys. The third is Node.js 22+, and you can check your installed version with:

```bash
node --version
```

The key and the contact identity go into `.env.local` as `ANTHROPIC_API_KEY` and `EDGAR_IDENTITY`.